Seat fees stay the same when a usage-based Claude Enterprise organization restricts Claude's model processing to servers in the United States. What changes is the usage portion of the bill, where Claude Opus 4.6, Claude Sonnet 4.6, and later models are charged at 1.1x standard API rates. An organization estimating the cost of this setting, called US-only inference, should apply the multiplier to that usage and leave seats out of the calculation.